**In our spend export, prompt tokens seem huge relative to what people type. Isn't that column just user messages? And where does thinking get counted?**

It covers more than typed messages. In the spend report CSV exported from Claude Team or Enterprise Analytics, `total_prompt_tokens` counts the tokens on the input side of each request, including system prompts, conversation history, user messages, tool definitions and so on. Thinking falls on the output side: `total_completion_tokens` counts the tokens Claude generates when it responds, extended thinking tokens included. The third count, `total_requests`, is the number of individual API calls made to Claude. Each time an app or a user sends a message and gets a response, one request is added.